**Wrong state file, rejected key or bad flag**

Pointing a check of the Access Transparency transparency log (beta) at a state file from another organization's origin is a configuration error. An unreadable state file belongs in the same category, as do an absent or badly formed flag and an unset `ANTHROPIC_COMPLIANCE_ACCESS_KEY` variable. A key that draws `401` or `403` from the API also counts, provided that no checkpoint (the log's signed statement of its contents) has verified yet. `axt-verify` ends with exit status `2` in all of these situations.